Charts alone have never held the attention of the board at Amara's food bank network. She wants to explain what the year's figures mean, perhaps with a voiceover, in a style that looks like the rest of the organization's materials.

Claude Data, which Anthropic made generally available on November 10, 2026 as the renamed Claude Dashboards, has two features that apply. First, a user can work with Claude in Claude Data to draft data stories or narrated videos from their metrics. These are drafts for the user to review before sharing, so Amara would check the story or video herself before the board sees it.

Second, design systems are now supported in Claude Data, which is how a team matches its own look and feel. To use any of this, Amara needs a data connector, such as a warehouse or CRM.